**Handling a 400 when retrieving a Message Batch**

An HTTP 400 from `GET /v1/messages/batches/{message_batch_id}` in the Claude API can be examined by reading the response body at `error.details.error_code`. The status alone does not separate the endpoint's listed cases, because both of them use 400. Error handling should also allow for the general HTTP errors that every method may return. For Retrieve a Message Batch (beta reference), the listed values are `organization_on_hold` and `claude_code_key_creator_not_member`.